**The four free wins and their two caveats**

Prompt caching, token hygiene, batch processing and a prompt audit against the model currently in use are the Claude API levers that reduce spend without reducing output quality. Two of them carry a warning. Batch processing gives 50% off but trades away latency, so it suits work that can wait up to 24 hours. Context editing, which is one form of token hygiene, cost more than it saved on the short run Anthropic measured and made no difference on the long run. Those measurements are internal and directional.